**Migrating a workload from the Claude API to the Google managed version of Claude on Google Cloud. Whose retention docs do I read now?**

Read Google Cloud's. On Claude Models on Google Cloud (Google managed), the cloud provider is the data processor, not Anthropic, so the equivalent retention controls are described in that platform's own data retention and compliance documentation. Amazon Bedrock works the same way: the cloud provider processes the data, and Bedrock's documentation is the place to look. Check the offering name carefully, because each cloud has a counterpart where Anthropic remains the data processor, namely Claude Models on Google Cloud (Anthropic managed) and Claude Platform on AWS.